# Questions about old and new versions of Claude Desktop on Claude for Government

**Does a Configuration sync issue banner mean the profile is wrong?**
On Claude Desktop releases earlier than 1.34493.0, this banner can simply be how an ended Claude for Government session appears. Releases earlier than 1.32352.0 also display it when they request the **Apply settings from your organization?** approval, with "bootstrap response is missing required field(s): inferenceGatewayBaseUrl". Bring the app to the latest version, and then sign in again or answer the prompt.

**Why does Code refuse to run when Chat and Cowork are fine?**
**This version of Claude Desktop is too old for the Code tab** concerns the agent helper, the component containing the Claude Code that runs Chat, Cowork, and Code. Claude for Government doesn't accept a helper that old in Code. Either the app is out of date or it hasn't downloaded its new helper. Update it, allow `downloads.claude.ai`, and restart it.

**Can an update itself stop sessions from starting?**
Yes, if the device's Claude Code managed settings set `requiredMaximumVersion` below the Claude Code that the update brings. Chat, Cowork, or Code then fails with **Managed settings kept Claude Code from starting**, **Claude Code crashed**, or (in Chat and Cowork from version 5.1231.0) **Claude Code couldn't start**. The app's log file, `main.log`, confirms it by saying that Claude Code "is newer than the maximum version allowed by your organization". Raise or remove the setting on that device.

**What is the Some servers may need an update window?**
That window, like the notice "Claude may stop connecting to some older servers", is an advance warning. Administrators follow the *Notice about older servers* guidance for it.